Executing the standard Business Associate Agreement (BAA) in the Claude Console enables HIPAA readiness for an eligible Claude API organization. Download the BAA and the HIPAA Implementation Guide, then accept the agreement as an authorized legal representative of the organization. Each step becomes available only after the prior document is downloaded. The enablement is bound to the exact BAA version that was downloaded, it is permanent, and the HIPAA readiness controls can take up to an hour to apply after acceptance.